**Append-only for caching covers preserved thinking**

Append-only design, in which a Claude API harness adds to a conversation without altering sent content, satisfies two mechanisms at once. Prompt caching needs it, and preserved thinking (the check that `thinking` blocks on models such as Sonnet 5.5 and Claude Fable 5.1 match their original conversation) needs very nearly the same discipline. Most edits that invalidate thinking also restart the prompt cache. A harness already kept append-only for caching has no extra price to pay for preserved thinking.